**Q: Long-running agent, and its context might get wiped midway through. Is Claude told anything about saving its work as it goes?**

Yes, when the request includes the Claude API memory tool (`memory_20250818`), which stores files under `/memories` through a handler that your application runs. The API then adds a memory protocol to the system prompt with two steps. Claude is first told to use the `view` command to check for earlier progress. It is then told to work on the task while recording status, progress and thoughts in memory.

A closing clause addresses your scenario directly:

```text
ASSUME INTERRUPTION: Your context window might be reset at any moment, so you risk losing any progress that is not recorded in your memory directory.
```

Your application does not have to send this text.